An IT technician named Marcus is pricing laptops for a dental office, and his hand-made spreadsheet is a mess. One manufacturer writes "Memory" where another writes "RAM." Battery life appears as "up to 15 hours" on one site and "12 hrs mixed use" on the next. On a third page he cannot find the memory figure at all.

Claude in Chrome, the browser extension available on paid plans, handles these mismatches when it compares products. It maps differing labels such as "Memory" and "RAM" onto one consistent label, and it turns differently phrased battery claims into comparable estimates. It can also pull specs buried in collapsible sections, such as a "Tech Specs" accordion.

Marcus opens the laptop pages in separate tabs, logs into Google Docs, and asks Claude to extract the specs into a side-by-side comparison table.